Reviewing an automated agent's settings, Yuki, an engineering manager, spots a spending cap of "2500" in US dollars and is alarmed. She had approved twenty-five dollars, not twenty-five hundred.

The setting is correct. In Claude Managed Agents (beta, Claude API), a deployment is a configured instance of an agent, and its `budget` field can be a limit on cost:

```json
"budget": {
  "type": "limit",
  "max_list_cost": {
    "amount": "2500",
    "currency": "USD"
  }
}
```

The `amount` inside `max_list_cost` is counted in cents, so `"2500"` with currency `USD` means $25, and `"500"` would mean $5. It is also a string rather than a JSON number, so it is written in quotation marks. The unit matters in the other direction too: had someone entered `"25"` to match Yuki's approval, the limit would have been 25 cents.